A linguist is assembling a corpus from dozens of online archives, and asking for access to each address in turn has become tedious. Her Claude Science code runs on a machine she connected, in the sandbox that limits which files and sites it can reach.

To open HTTPS sites for the chat without naming each one, she asks Claude to "allow any website".

That convenience has a cost. With any website allowed, code can send any file it can read to any site, and it can reach some of her organization's internal sites. In **Auto** mode, or if she chose **Always allow** for an earlier site, Claude can allow sites without asking her to confirm. If the machine's admin limits sites, or Claude Science uses her organization's proxy, she has to ask for permitted sites one at a time instead.